A biotech company's analysts log in to Claude Desktop with their Google accounts. Ingrid, the administrator, wants developers to do likewise in the terminal and assumes she must create another app registration.

She doesn't. In-app Google sign-in, shown as **Vertex AI** with **Interactive sign-in** on the Enterprise Admin Console's **Connection** page, needs nothing more registered, because Claude Code uses the OAuth client she created for Claude Desktop.

Her checklist covers three other things. Developers need Claude Code 2.1.340 or later; on earlier versions, each one needs their own Google Cloud credentials instead. Each developer signs in with a Google account that has access to the project. On the network, the terminal must reach `oauth2.googleapis.com`, and the browser must reach `accounts.google.com`. Once Claude Code signs developers in, they run `/login` before it accepts prompts.